The Setup Guide for the Zoom Meeting SDK on Electron is a document inside the meeting-sdk skill of the partner-built Zoom plugin, which lives in Anthropic's knowledge-work-plugins GitHub repository. Its path is `partner-built/zoom-plugin/skills/meeting-sdk/electron/examples/setup-guide.md`. The guide opens by stating its scope: "This guide focuses on integration structure, not one-click install scripts." Its content is arranged as prerequisites, a minimal setup checklist and a security baseline, each describing how the parts of an Electron integration fit together.